**Our web app joins Zoom meetings hosted by other organizations. I figured the signature from our backend covers that just like it does for our own meetings. Am I missing anything?**

You are missing a token. The `zoom-meeting-sdk-web` skill in the partner-built Zoom plugin (in the `anthropics/knowledge-work-plugins` repository) flags a March 2026 authorization change for the Zoom Meeting SDK for Web: apps joining external meetings need OBF or ZAK tokens. The skill still calls for a backend signature endpoint, but among its common failure points it separately lists missing OBF/ZAK requirements for meetings outside the app account. Since your app joins meetings hosted by other organizations, plan for an OBF or ZAK token in addition to the Meeting SDK signature.